**Q: Reading a finished tool call from a Ruby stream**

*Streamed request with `tools:` via the Anthropic Ruby SDK. I need the arguments to run my tool. I wrote `block.type == "tool_use"`. Correct?*

Change the string to a symbol: the block type is compared to `:tool_use`. The accumulated message, which is the complete Claude API response that `stream.accumulated_message` returns after the stream ends, has a `content` list of blocks. Each tool-use block carries its input already parsed in `block.input`:

```ruby
stream.accumulated_message.content.each do |block|
  puts block.input if block.type == :tool_use
end
```

In this snippet, `stream` is the object returned by `client.messages.stream` with `tools:`. Tool input travels over the stream as fragments, but `block.input` gives you the parsed result, so there are no pieces to join or decode yourself.